Yusuf wants a nightly check that mentions only packages added or changed since the night before. His first attempt passed yesterday's report into today's run, but the report listed only the flagged packages, so the agent had no full list to compare with. He began writing code to dump everything it had read.

A resumed session in the Claude Agent SDK removes that work. It fits jobs that compare against everything the last pass saw. A dependency audit checks the full inventory the reviewer read, and most of that inventory never enters the reply. Feeding it forward by hand means serializing everything the reviewer observed.

In Python, Yusuf resumes with `ClaudeAgentOptions(resume=...)`, as the Claude Cookbook's scheduled repository reviewer does. Long-lived sessions grow cost and can anchor on old conclusions, so he resets his weekly or whenever the repository changes shape.